**Q: An old tutorial uses Claude Opus 4.1, and another uses Opus 4. I figure 4.1 at least is still available, right?**

Neither is available on the Claude API. Claude Opus 4.1 was retired on Aug 5, 2026, and Claude Opus 4, which some people write as Opus 4.0, was retired on Jun 15, 2026. For both, the suggested replacement is Claude Opus 5.6, with the model ID `claude-opus-5-6`. Those retirement dates also cover Claude Platform on AWS, Claude Models on Google Cloud (Anthropic managed) and Microsoft Foundry. Amazon Bedrock and Claude Models on Google Cloud (Google managed) keep separate schedules of their own.